**The ownership rule behind Claude Tag API `404` responses**

The ownership rule of the Claude Tag API limits what an organization can see. An organization owns a Slack workspace and its channels while the connection that an owner made in claude.ai is active. A request for a channel or workspace outside that ownership returns the same `404` as a request for one that doesn't exist, so the response can't separate the two cases. The API is in beta for Claude Enterprise organizations.